**How closely must a federation issuer's URL match the token?**

*For workload identity federation on the Claude API, is the issuer URL just a rough label? I figured anything on the provider's domain would be close enough.*

Close enough doesn't work. In a `BetaFederationIssuer`, the beta object that records an external OIDC identity provider your organization trusts for the RFC 7523 jwt-bearer grant, `issuer_url` must match the JWT's `iss` claim exactly. The human-readable label is the separate `name` field. An issuer for GitHub Actions has these two values:

```json
{
  "issuer_url": "https://token.actions.githubusercontent.com",
  "name": "github-actions"
}
```

For that issuer, the `iss` claim in the JWT has to be exactly `https://token.actions.githubusercontent.com`.